**`--plugin-dir copy of "<name>" ignored: your organization requires its own copy`**

This Claude Code message means that the plugin you loaded with the `--plugin-dir` flag was ignored, because your organization requires its own copy of that plugin. The `<name>` placeholder holds the plugin's name. Your copy can still be loaded as well. To do that, open the manifest of your copy and change its `name` field.